Planning a lift-maintenance agent for a ski resort operator, a developer notes that the `effort` setting is rated "Yes" for both zero data retention and HIPAA readiness in Anthropic's platform features eligibility table. She intends to run the agent on Claude Managed Agents and assumes the ratings come along.

They don't. The table lists features related to both the Messages API and Claude Managed Agents, some available in only one of them, but each rating describes eligibility in the Messages API. The `effort` row names `/v1/messages` as its endpoint.

Inside Claude Managed Agents, no feature is eligible for legacy zero data retention (Legacy ZDR) or HIPAA readiness, with one exception: self-hosted Managed Agents under Legacy ZDR. If her organization has Legacy ZDR and wants the agent inside that arrangement, the Managed Agents option is the self-hosted one. That exception doesn't extend to HIPAA readiness.